**Sales, Finance, Data, Legal: what does each of those Cowork plugins from Anthropic do?**

All four belong to the set of 11 Cowork plugins that Anthropic open-sourced. The Sales plugin researches prospects, preps deals, and follows the user's sales process. Finance is for analyzing financials, building models, and tracking key metrics. With Data, the work is querying, visualizing, and interpreting datasets. Legal reviews documents, flags risks, and tracks compliance. A Cowork plugin is a bundle of skills, connectors, slash commands, and sub-agents that tailors Claude to a role.